A university IT specialist built a page that should light up whenever a lecture goes live on Zoom. Lectures start and finish, yet her server hears nothing about them. She is missing webhook events, the notifications such as `meeting.started` that Zoom sends to an app's endpoint. The partner-built Zoom plugin for Claude addresses this symptom in its "Meeting Details with Event Subscription" guide. Its error table attributes missing events to a subscription that is not active, and the listed solution is to check Event Subscriptions in the Zoom Marketplace. The guide treats event subscriptions as a prerequisite, configured in a one-time setup phase before any events are received. She goes to marketplace.zoom.us, looks at the Event Subscriptions for her app, and confirms that the subscription for her meeting events is active.